# Pairing Session Transcript: How Many Skills, and Which Versions?

Two engineers are planning a reporting tool on the Claude API that uses Agent Skills, the folders of instructions, scripts, and resources that run through the code execution tool.

**Imani:** Where do the Skills go in a Messages API request? I expected a top-level field for them.

**Tomasz:** They sit one level down. The request takes a `container` parameter, and `container` holds an array named `skills`.

**Imani:** We have 26 Skills in mind. Can I list them all?

**Tomasz:** Not in one call. A request accepts up to 20, so each call should carry the subset that its job needs.

**Imani:** What is the smallest valid entry?

**Tomasz:** Two fields, `type` and `skill_id`. Both are required, so `{"type": "anthropic", "skill_id": "xlsx"}` is complete. Adding `version` is your choice, and its purpose is to hold the request to one specific version of the Skill.

**Imani:** If I add it, what do I write?

**Tomasz:** That depends on whose Skill it is. For one of Anthropic's pre-built Skills, a pin is a date, such as `20251013`. For a custom Skill that we uploaded, it is a version ID in the style of `skver_01AbCdEfGhIjKlMnOpQrStUv`. The word `latest` is accepted for either kind.

```python
container={
    "skills": [
        {"type": "anthropic", "skill_id": "xlsx", "version": "20251013"},
        {
            "type": "custom",
            "skill_id": "skill_01AbCdEfGhIjKlMnOpQrStUv",
            "version": "skver_01AbCdEfGhIjKlMnOpQrStUv",
        },
    ]
}
```

**Imani:** So that Python fragment has one of each. Could I publish it as a public sample?

**Tomasz:** The first entry suits a public sample, since every user has access to Anthropic's Skills. The second refers to a custom Skill, and those stay private to the workspace they belong to.